Halfway through a chat with Claude about her company's trucks, a dispatcher at a landscaping firm realizes that reading the data is only part of her job. A new depot needs setting up, a truck has a fault she has already seen, and her manager wants a report. She would rather not switch windows for each task.

If her fleet is in MyGeotab, the MyGeotab MCP plugin from the Claude marketplace addresses this. Its listing says that users can bring live fleet data into Claude and then act on it "without leaving the conversation." It names three kinds of action: setting up zones and rules, acknowledging faults, and generating reports. By the listing's account, then, the plugin is not limited to viewing data, and these actions happen inside the Claude conversation.